Counting requests is not enough when packing Claude prompts into one asynchronous submission. A job of 40,000 requests is well under the ceiling of 100,000, yet if those requests carry long documents or images and add up to more than 256 MB, they exceed the size ceiling and need to be split. Both numbers, 100,000 requests and 256 MB, are the per-batch limits of Claude's Message Batches API.